# Change-impact table: what an edit does to Claude prompt cache entries

Prompt caching in the Claude Messages API reuses a prefix, meaning the opening stretch of a request. A block marked with `cache_control` is a breakpoint, and the entry stored for it is a hash of everything from the start of the prompt through that block. It is never a hash of the marked block in isolation.

Prefixes are assembled as `tools`, then `system`, then `messages`. The system level sits on top of the tools, and the messages sit on top of both. Since the hash is cumulative, an edit to the breakpoint block or to anything ahead of it yields a new hash on the next request.

Consider a recipe assistant with one breakpoint after its tool definitions and another after its system text:

| Edit | Hash at the tools breakpoint | Hash at the system breakpoint |
| --- | --- | --- |
| Reword a tool definition | Changes | Changes |
| Update the daily menu in `system` | Unchanged | Changes |
| Send a new question in `messages` | Unchanged | Unchanged |

The table explains why static material comes first. Tool definitions, system instructions, context and examples go at the beginning, with `cache_control` where the reusable part stops. One breakpoint there can work alone, because automatic prefix checking locates the longest prefix that a prior request wrote.

The recipe assistant uses two because its sections change at different frequencies: the tools rarely move, while the menu updates daily. A request may define up to 4 breakpoints, whether for that purpose or for finer control over exactly what gets cached.